Grace has just become an admin for a university press's Claude organization and hasn't changed any settings. She notices that editors can already pass workflows to individual colleagues, yet nobody can send one to a whole team, and she wonders whether something is broken.

These are the defaults. The Skill sharing toggle, which lets users share skills and plugins with specific colleagues, starts on for Team plans and for Enterprise plans that haven't set a skills preference. The Share with groups toggle, for sharing with an entire group, starts off until an admin enables it.

The starting point differs for organizations with HIPAA readiness or other regulated configurations. There, both skills and skill sharing are off by default, and an admin can turn them on in the "Policy" tab of Organization settings > Plugins & skills.